A business owner knows their own busy and quiet seasons better than a short sales record does, and a multiplier made up from something like nine months of data is only a guess. For that reason, one full year of history is the threshold for seasonal adjustment in inventory-planner, the reorder-planning skill in Anthropic's small-business plugin (repository anthropics/knowledge-work-plugins). Below a year, Claude is instructed to say so, skip the adjustment and ask the owner. At a year or more, the upcoming period is set against the matching period from the previous year and adjusted accordingly.